**Meeting minutes: agreeing on the account-use answer**

**Topic:** Two AWS accounts that a language-learning company is linking to its Anthropic organization in Anthropic's Verification Portal.

**Background.** Diego explained that after verification access is granted, and before the link is verified, the portal can ask what an AWS account or Google Cloud project is used for. The choices are **Internal use** and **Customer use**. The team can't edit the answer afterward, and a change has to go through Anthropic support, so he wanted agreement before anyone clicked.

**Account A: engineering tools.** It runs coding help for developers and data analysis for the finance team. Everyone agreed on **Internal use**, which covers assistants, coding help, or data analysis for you or your team. Diego noted that some access levels work only with this answer.

**Account B: the public practice app.** Two arguments for **Internal use** were raised, and both were rejected.

1. Hana pointed out that learners pay nothing for the app. Price isn't the test. A product or service that people outside the business use is **Customer use** even if it's free.
2. Kwame pointed out that learners never type a prompt, because the app shows them exercises that Claude generated from the company's own instructions. That doesn't change the answer either. **Customer use** applies even when end users can't prompt the model.

**Related point.** Kwame proposed merging both workloads into one account. Declined, because a company with both uses keeps internal use and customer use in separate accounts.

**Decisions.** Account A: **Internal use**. Account B: **Customer use**. Diego completes both links.